**Self-test: predict the behaviour on `anthropic` Python SDK 1.x**

Each item describes code that was written for 0.x of the `anthropic` Python SDK. Decide what 1.x requires before reading the answer.

**1. A logging helper runs `isinstance(x, anthropic.Stream)` on an object from `client.messages.stream()`. What is the result?**
The result is `False`, and the same holds for `anthropic.AsyncStream`. The compatibility shim that made the check match was removed together with its `DeprecationWarning`.

**2. Which class should the helper name, and is `anthropic.Stream` ever still correct?**
It should name `anthropic.lib.streaming.MessageStream`, or `AsyncMessageStream` for async code. `anthropic.Stream` remains correct for one kind of value, the raw stream that `create(stream=True)` returns.

**3. An uploader passes an iterator of chunks to `client.put` as `body=`. Where does the iterator belong?**
It belongs in `content=`. On `client.get`, `client.post`, `client.put`, `client.patch` and `client.delete`, 1.x always JSON-serialises `body=`, so raw `bytes` and iterators for streaming uploads use `content=`.

**4. How many edits does this line need?**

```python
client.post("/v1/example", body=b"raw payload", cast_to=httpx.Response)
```

It needs two: `body` becomes `content`, and the response type moves from `httpx` to `httpx2`.

```python
client.post("/v1/example", content=b"raw payload", cast_to=httpx2.Response)
```

**5. What is the new name for `anthropic.HUMAN_PROMPT`?**
There is none. `anthropic.HUMAN_PROMPT` and `anthropic.AI_PROMPT` were removed with no replacement, so a rename cannot fix code that depends on them.